The planning tools of the Adobe Workfront plugin for Claude, the ones whose names begin with `planning_`, all deal with workspaces:

- `planning_get_workspace`
- `planning_get_workspace_list`
- `planning_create_workspace`
- `planning_create_workspace_from_template`

Their names indicate getting a workspace, getting a list of workspaces, creating a workspace and creating a workspace from a template.